`BetaMessageParam::with()` and its non-beta twin `MessageParam::with()` return the class that matches `role` in the Claude API PHP SDK for API version `2026-10-21`. Their first parameter is now `role`. Calls using named arguments are unaffected. A positional call in the former order, `content` then `role`, throws `UnhandledMatchError`, and PHPStan gives no warning about it. If `content` is a list or `role` is an enum case, the failure is a `TypeError` instead.

```php
// Old order, now throws
MessageParam::with('Hello, Claude', 'user');

// New order
MessageParam::with('user', 'Hello, Claude');
```